A coordinator pinned to `"us"` cannot be combined with a roster member pinned to `"global"` or with one left unpinned in a Claude Managed Agents multiagent setup. Every agent involved, coordinator included, has to name one shared geography for its model requests, or else all of them must leave the geography unset. The setting that has to match is `inference_geo` in each agent's `model` config, part of the `managed-agents-2026-04-01` beta.